**Locating the plant profile and rates**

Before any pricing, the plant profile and the stored rates have to be found; they are read at `profile_path` and `rates_path`, after the `setup_page_first` step is done. The lookup starts with the `find` command of the shared script `plant_setup.py`:

```
python3 -I <this skill's folder>/../../shared/scripts/plant_setup.py find
```

The working directory stays the task's own folder, since changing directory into the plugin is forbidden. This is the opening instruction under Inputs in `quote-build`, the quoting skill of Claude for Manufacturing.